**Newbie question: in a Claude moderation prompt with lots of text in it, what marks which part is user content and which part is my rules?**

XML-like tags do. Anthropic's Python batch moderation prompt, sent to `claude-haiku-4-5-20251001`, wraps the user content in a `<messages>` block and the unsafe categories in a `<categories>` block. Each message becomes its own `<message id={idx}>{msg}</message>` element, separated by newlines, and each category gets one line. A filled-in prompt fragment looks like this:

```
Messages:
<messages>
<message id=0>Loved the new album!</message>
<message id=1>See you at the meetup.</message>
</messages>

Unsafe Categories:
<categories>
Hate
Self-Harm
</categories>
```

The `id` is the message's position in the batch, and the prompt asks Claude to report violations by that number.